**I've pulled everything together in the Bio-Research plugin's problem-selection workflow and have a committee meeting coming up. Is there a final test of whether the plan is ready, and any last reading to do?**

There are both. The checkpoint for Integration and Synthesis (Skill 8) in the scientific-problem-selection skill asks whether you can communicate your project compellingly in 1 minute, in 5 minutes and in 1 page, and whether all the pieces fit together coherently. The reading is Literature Integration Point 6, which gathers final references for the integrated plan, key papers for each of its sections, and communication examples from leaders in your field.